`scope_id` is the filter on `GET /v1/files` that narrows the Files API list to one Claude Managed Agents session (beta), taking the session ID as its value. Filtering this way requires the `managed-agents-2026-04-01` beta header, passed explicitly. The CLI command for the listing is `ant beta:files list`, and Python uses the beta client method:

```python
files = client.beta.files.list(
    scope_id="sesn_abc123",
    betas=["managed-agents-2026-04-01"],
)
for file in files:
    print(file.id, file.filename)
```